An internal-tools developer at a travel company runs an MCP server, a program that Claude Code connects to, which books test environments. Halfway through a task the server sometimes needs the user to supply a few details, and she wants it to be able to ask.

Claude Code 2.1.76 added MCP elicitation support. With it, MCP servers can request structured input mid-task through an interactive dialog, which presents either form fields or a browser URL. Her server can use the form fields for the missing details.

Two hooks arrived alongside it, `Elicitation` and `ElicitationResult`. They intercept and override responses before those are sent back, so she can use them to adjust an answer before her server receives it.